The CA fingerprint check for a Claude Enterprise MCP tunnel covers every install of that tunnel. Print the certificate authority (CA) fingerprint for each one, counting stopped installs and installs that share a cluster or host. On Helm, run it with the install's own name and cluster context. On Docker Compose, work from the install's own deployment directory. An added host uses the CA of its first host.